**Two kinds of registration update, two HTTP methods**

Updating a Zoom meeting's registration questions and updating a registrant's status require different verbs. Questions live at `/meetings/{meetingId}/registrants/questions`, where `GET` lists them and `PATCH` changes them. Status lives at `/meetings/{meetingId}/registrants/status` and is changed with `PUT`. The Zoom Meetings API reference bundled with the Zoom plugin for Claude (anthropics/knowledge-work-plugins) gives the operation IDs as `meetingRegistrantsQuestionsGet` for listing questions, `meetingRegistrantQuestionUpdate` for updating them, and `meetingRegistrantStatus` for the status change.